A small newsletter about city council meetings depends on an agent that gathers the week's agendas. At present a script on the editor's old laptop starts each run, and when the laptop sleeps, Friday's issue has no material.

Scheduled deployments in Claude Managed Agents fit recurring work like this. A scheduled deployment runs an agent on a cron schedule, a timetable of repeating run times, so that the agent starts sessions by itself.

The developer expresses the newsletter's weekly timing as a cron schedule and lets the deployment run the agenda-gathering agent on it. Sessions then begin from the schedule, with no person or outside script needed to launch each one, and the laptop can be retired from its trigger duty.